**Q: Full list of Vertiso Memory tools?**

The Vertiso Memory listing in the Claude marketplace names 14 tools:

```
archive_memory
forget
get_memory
goodbye
handoff
handoff_resume
hello
list_recent
recall
remember
search
unarchive_memory
update_memory
whoami
```

Vertiso Memory, a memory layer for AI agents, exposes its toolset over MCP. The listing describes several of these directly: `remember` captures a durable fact, `recall` does hybrid search with synthesized answers, `search` does a ranked hybrid record lookup, and `get_memory` inspects specific memories. It also counts `hello` and `handoff` among the session tools that let work continue across sessions and devices.